Renaming a claude.ai chat may not surface it in the next incremental Compliance API export, because only three changes are known to place a chat ahead of the saved cursor: a new message, a move into or out of a project, and deletion in claude.ai. Claude Enterprise exporters therefore see both new chats and older changed ones, and should handle them idempotently by chat `id`, so that a repeat does no harm. The saved cursor is the final page's `last_id` from an `order_by=updated_at` List chats walk, passed back as `after_id`.